**Can a link attach a file to a Claude Code session in Claude Desktop?**

Attaching a file through a link is not currently supported for Claude Code sessions in Claude Desktop on macOS, Windows, and Linux. This can be confusing, because the Claude Code deep link does accept a parameter for the purpose: `file` on `claude://code/new`, which takes an absolute path. Being accepted is different from being supported in this case. The Claude Cowork deep link differs, since `claude://cowork/new` uses `file` to attach files and allows it to be repeated.

```
claude://cowork/new?file=%2FUsers%2Fme%2Fdocs%2Fnotes.md
```